Claude Duet pays with a one-time card when it uses Link, Stripe's digital wallet. The payment happens once the user has approved the amount in the Link mobile app or at app.link.com, and the card is limited to that approved amount. The Claude changelog described this behavior on October 21, 2026, when it announced Link payments in Claude Duet as a beta feature.